Three combinations are open to a developer who wants schemas enforced in a Claude API request. One request can shape only Claude's response, another can validate only tool names and inputs, and a third can do both at once. Shaping the response uses `output_config.format` (JSON outputs), validating tool calls uses `strict: true` on a tool (strict tool use), and the two structured outputs features work independently.